**From Google Cloud to Foundry without re-picking a model**

After an acquisition, a greenhouse-monitoring advisor must leave Claude Models on Google Cloud (Google managed) for Microsoft Foundry. It runs Claude Fable 5.2 and condenses season-long grower conversations while replies keep coming.

That behavior comes from background compaction, the Messages API beta (`compact-2026-09-04`) that writes a summary in a parallel request. Google-managed Claude Models on Google Cloud and Microsoft Foundry hosted on Anthropic share one list for it: Claude Fable 5.2, 5.1 and 5; Mythos 5.2, 5.1 and 5; Opus 5.6, 5.5, 5, 4.8, 4.7 and 4.6; Sonnet 5.6, 5.5, 5 and 4.6; and Haiku 5.5.

Fable 5.2 therefore carries over, provided the destination is Foundry hosted on Anthropic. Foundry hosted on Azure has a shorter list with no Fable model, so the team confirms the hosting type before migrating.